Before a Windows app calls `helper->startLiveTranscription()` on the Zoom Video SDK's live transcription helper, the partner-built Zoom plugin in anthropics/knowledge-work-plugins advises a guard:

```cpp
if (helper->canStartLiveTranscription()) {
    helper->startLiveTranscription();
}
```

The reason is that a session may not have the live transcription feature enabled. According to the plugin's guide, that condition produces the problem it names "Transcription Not Available", and testing `canStartLiveTranscription()` first is the remedy.